Before submitting a Claude Code plugin to Anthropic's directory, you can have validation fail on problems that would cause the submission to be refused. That kind of failure produces exit code `1`, and its verdict line begins `Validation failed (--profile directory`. To turn the behavior on, use Claude Code v2.1.305 or later and append `--profile directory` to the validate command in your shell:

```bash
claude plugin validate ./my-plugin --profile directory
```